**Asking Claude about a local scanned PDF from a terminal**

A scanned file such as `scan.pdf` can go to `claude-opus-5-6` in one shell command, with no separate encoding step. The user message carries two content blocks: the PDF and a text instruction. Writing `data: "@./scan.pdf"` inside a base64 `document` block makes Anthropic's `ant` CLI read and inline the file. The command is `ant messages create`:

```sh
ant messages create --model claude-opus-5-6 --max-tokens 1024 \
  --message '{role: user, content: [{type: document, source: {type: base64, media_type: application/pdf, data: "@./scan.pdf"}}, {type: text, text: "Extract the text from this scanned document."}]}'
```